# Lecture notes: where the waiting time goes in a multi-tool Claude turn

A Claude API response may carry several `tool_use` blocks, each asking the application to run a tool. All results go back together in the next user message, so the way the calls are scheduled determines how long that message takes to assemble.

**1. Scheduling belongs to the developer.** The API prescribes no execution order. Concurrent, sequential in order of appearance, and mixed strategies are all acceptable.

**2. Overlap independent reads.** Consider a travel assistant asked to look up flights, hotel prices and weather. `asyncio.gather` or `Promise.all` starts the three lookups together and lowers latency. This is usually safe when the operations are read-only and don't depend on each other.

**3. One slow custom tool need not finish first.** Suppose a fourth call builds a long itinerary report. Async tools, an optional feature for slow custom tools, allow that call's `tool_result` block in the next user message to have `status: "running"`. The report's output is then sent in later messages. The call still has a result block in the reply, so it isn't left unanswered.

**4. Some batches can't be overlapped.** The computer use tool and the browser use tool are stricter than custom tools. When Claude returns several of their member tool calls in one turn, known as a batch action, the application runs them sequentially in the order they appear and halts at the first failure. The calls it skips are answered with the exact text that the tool defines, and not with wording of the developer's choosing.

**Exercise.** For each tool in your own agent, record which of points 2, 3 and 4 applies, if any.